Moving personal data out of the EEA calls for appropriate safeguards, and SCCs, adequacy decisions and BCRs are the mechanisms offered for that purpose. This is the international transfers obligation of the General Data Protection Regulation (GDPR) as stated by `compliance-check`, a skill in the legal plugin of the anthropics/knowledge-work-plugins repository. One sample request the skill accepts is "We need to process EU customer data in our US data center".